For Meta ads, Reels, Stories and new iterations of creative, the Facebook Ads Optimizer - Automations.app plugin in the Claude marketplace offers a skill that produces drafts. Those drafts cover Facebook and Instagram ads, primary text, headlines, descriptions and briefs, and they are described as evidence-based. The skill that writes them is facebook-ads-creative-copy.